Pagination and caching information come back alongside the prompt templates when a Model Context Protocol (MCP) client lists them. In the example reply for specification version 2026-07-28, the pointer to the following page is `nextCursor`, and caching is described by `ttlMs` (600000 there) and `cacheScope` (`"public"` there). The templates sit in the `prompts` array, and `resultType` is `"complete"`. Together these make up the example `result` of a `prompts/list` request.

```json
"nextCursor": "next-page-cursor",
"ttlMs": 600000,
"cacheScope": "public"
```